Extracting a brand's voice, audience and offer from its website is done in @quickdesign/cli with `quickdesign brand dna <url>`, which runs a full Claude-streamed extraction. Scraping the visual elements of a site, namely its colors, fonts and logo, is the other option. QuickDesign's CLI README groups both capabilities under the feature name Brand DNA.